The owner of a chain of yoga studios bills members on a repeating schedule through Pine Labs. Before a pricing meeting she wants to see which plans exist and which memberships are in a particular status, narrowed to one billing frequency and to amounts she cares about.

Pine Labs Payments Assistant covers recurring payments. The plugin connects Claude to a Pine Labs merchant account and reviews three kinds of record: subscription plans, subscriptions and subscription presentations. It offers filters for status, frequency, amount and date. She can therefore ask Claude in plain language for subscriptions of one status and frequency, then narrow by amount or date. The subscription tools are read-only, which means she can review plans and subscriptions this way but cannot change them through the plugin.